A developer at a manufacturing firm wants Claude to read machine-maintenance records from internal tools. Her first idea was to forward a port on the factory firewall so that requests could come in, and the network administrator turned it down.

MCP tunnels on Claude Platform, in research preview on the Claude API, work in the other direction. To reach private Model Context Protocol (MCP) servers, she deploys the tunnel stack, which consists of two components running inside her own network: cloudflared and the proxy. cloudflared is Cloudflare's open-source tunnel connector. It opens outbound-only connections to the tunnel edge, then carries encrypted traffic from Anthropic to the second component, the proxy, which is Anthropic's routing piece. Because cloudflared initiates the connections from inside, her request to the administrator becomes one for outbound access from cloudflared to the tunnel edge.